Halfway through a refund conversation, a customer-support agent for a bike shop receives a reply from Claude that includes a call to its refund tool. The tool is strict (`strict: true`), meaning Claude's input must match the tool's schema. The reply's stop reason, however, is `schema_enforcement_failed`, which the Claude API can return on models later than Claude 5.5 when output doesn't match the schema. The developer wonders whether the refund call is still safe to execute.

It should not be executed. Recovery begins by discarding the whole response. The agent runs none of the tool calls in it, even ones that look complete, and it leaves the response out of the conversation history sent with later requests. Tools should run only when the stop reason is `tool_use`. Once the response has been thrown away, the agent's code can send the request again.